**A direct call can arrive for a tool meant for code only**

A Claude API client may mark a tool for programmatic tool calling only, meaning calls from Claude's code in the code execution container, and still needs to handle a direct `tool_use` block for it:

```json
{
  "type": "tool_use",
  "id": "toolu_abc123",
  "name": "query_database",
  "input": { "sql": "<sql>" },
  "caller": { "type": "direct" }
}
```

The API doesn't hard-block such calls. The setting involved, `allowed_callers`, shapes the tool's presentation and gets validated against `tool_choice`. It strongly guides supported models such as `claude-opus-5-6`, yet it cannot serve as a security boundary.